**Q: Can AI just make the call for me once it's done the research?**

The call stays with you. Claude Academy's AI Fluency for Small Businesses course teaches that AI accelerates research but does not replace expertise. The business owner remains the decision-maker and applies their own business judgment to whatever the AI gathered.

The lesson on researching with AI illustrates this with Mak, CEO of MAKS Enterprises TIPM Rebuilders, who demonstrates working with AI while using his domain expertise and judgment. For your own business, let the AI speed up gathering and synthesizing information, then decide what to do with it yourself.